Four tools, named `list_categories`, `list_spreadsheets`, `query_transactions` and `update_transactions`, appear together on one listing in the Claude marketplace. They belong to a plugin whose stated purpose is to let Claude access a user's spreadsheet transactions so that the user can ask about their spending. That plugin is Tiller, and the spreadsheet it connects to is the user's Tiller spreadsheet.